An e-learning company that grades essays with two Claude models divides total dollars by total tokens and gets one blended price that explains nothing. The analyst wants a separate rate for each model and each kind of token.

With the Usage and Cost Analytics API, she groups both reads the same way and adds one grouping to the cost side, over the same range:

```
GET /v1/organizations/analytics/usage
  group_by[]=model, group_by[]=service_tier

GET /v1/organizations/analytics/cost
  group_by[]=model, group_by[]=service_tier, group_by[]=token_type
```

Every `token_type` value is the name of the `/usage` field to divide by. A cost row with `token_type` of `output_tokens` divides by `output_tokens` in the usage row with the same model and tier. Amounts are in cents, and rows on the `priority` tier are dropped because their token cost reads zero.